Privacy impact assessments (PIAs) at Anthropic are drafted with help from Claude, according to the company's December 2025 article about its legal team. The team uses MCP (Model Context Protocol) servers, which pull information from other systems into Claude, to connect Claude to a Google Drive folder of previous PIAs. A Skill, a file of instructions that Claude reads for the task, tells it about format and concerns. With this setup, a lawyer can ask Claude to write a new PIA based on the earlier ones.